**Scientific Problem Selection: a skill for choosing and steering research**

Researchers have to decide which problem to work on and what to do when a project stalls. Scientific Problem Selection is a skill built for decisions of that kind. It belongs to the Life Sciences Marketplace for Claude Code, which lives in the GitHub repository anthropics/life-sciences and offers skills for life sciences research. The marketplace uses the word "skill" for a domain-specific workflow that extends Claude's expertise.

The skill's plugin ID is `scientific-problem-selection@life-sciences`. Its README entry calls it a "systematic framework for scientific problem selection and strategic research decisions," and names its foundation as Fischbach & Walsh's methodology from Cell (2024).

Help is offered in four areas: project ideation, risk assessment, troubleshooting projects that are stuck, and strategic scientific planning. The marketplace also lists four use cases:

1. A researcher pitches a new research idea and refines it.
2. A researcher evaluates the risks and feasibility of a project.
3. A researcher navigates the decision trees that arise in an active project.
4. A researcher does strategic research planning and chooses a problem.

Taken together, these uses cover both ideas that have not yet become projects and projects that are already running. The first two deal with shaping an idea and testing whether a project is feasible, the third addresses choices during ongoing work, and the fourth concerns planning at the strategic level.